Deep into a long session with a bridge bidding trainer, reuse of the conversation suddenly stops partway through the history, right where Claude's earlier reasoning sits. The rules prompt and the scoring tools are still being reused.

That pattern matches a dropped thinking block. Thinking blocks hold Claude's reasoning in assistant turns, and Claude API prompt caching needs the request prefix to match what was stored. When the API drops a thinking block that isn't preserved on a request, the cached prefix changes from that block's position onward on that request. Only the messages cache is invalidated; the tools and system caches remain valid. Blocks that the receiving model can read keep the cache intact when they are passed back unchanged. The trainer should therefore store each assistant turn as returned and resend its readable thinking blocks without edits.